# Three production architectures for Zoom meeting bots on Linux

The Zoom plugin's `meeting-sdk/linux` skill, published as a partner-built skill in Anthropic's knowledge-work-plugins GitHub repository, describes three production designs for bots built on the Zoom Meeting SDK for Linux. All three begin by joining the meeting. They differ in what they capture and what they deliver.

| | Transcription bot | Recording bot | AI meeting assistant |
|---|---|---|---|
| After joining | Calls `StartRawRecording` | Calls `StartRawRecording` | Transcribes in real time |
| Middle steps | Subscribes to audio, streams it to AssemblyAI or Whisper | Subscribes to audio and video, writes YUV and PCM, merges them with FFmpeg | Runs AI analysis, extracts action items |
| Final step | Generates a real-time transcript | Uploads to storage | Generates a summary |

In the recording bot, PCM is the format of raw audio and YUV is the format of raw video frames; FFmpeg combines the two before the upload. The transcription bot needs only the audio stream, which it passes to a transcription service. The assistant goes further than a transcript and ends with action items and a summary.

The `StartRawRecording` step is not optional in the first two designs. The skill points out that the Meeting SDK, unlike the Zoom Video SDK, grants raw data only with explicit permission, and a subscription to audio or video is possible only after `StartRawRecording()` has been called.